# What the computer use tool is

The computer use tool lets Claude operate a desktop on its own. Claude looks at the screen through screenshots and acts through mouse and keyboard control, much as a person at the machine would.

Anthropic defines the tool, and it ships as a *client toolset*. A toolset is a bundle of related tools, called member tools, that you switch on with a single declaration. For computer use, that declaration is one object in the `tools` array of a Messages API request:

```json
{"type": "computer_toolset_20260801"}
```

That one entry gives Claude 17 member tools. Among them are `screenshot`, `left_click`, `type`, and `zoom`.

The word *client* describes where the work happens. Claude only asks for an action. Your application carries out every call, inside an environment that you control. The same arrangement determines where the data lives: screenshots and files are captured and stored on your side, and Anthropic does not store them. The computer use tool is eligible for zero data retention (ZDR), although restrictions apply to Covered Models.

A request from Claude arrives as a `tool_use` block. Its `name` field holds the member tool, and the block also carries `"toolset_name": "computer"`:

```json
{
  "type": "tool_use",
  "id": "toolu_01WkoTUvSHDzTBu2xnGk8Ep8",
  "name": "left_click",
  "toolset_name": "computer",
  "input": { "coordinate": [512, 742] }
}
```

One turn often contains several such blocks. A group of calls issued together in a single turn is known as a batch action, so an application that implements the toolset has to be ready for more than one call per response.